**Questions about method in the August 2026 Claude in Chrome evaluations**

Anthropic's August 26, 2026 announcement of Claude in Chrome's general availability reported tests of prompt injection, meaning hidden malicious instructions meant to redirect an AI agent.

*Why was the initial evaluation retired?*
It had been saturated. Anthropic developed it when the Claude in Chrome pilot was released, and by August 2026 no attack in it succeeded against Claude Sonnet 5, Claude Opus 5 or Claude Fable 5 in the Claude Cowork harness. That 0% result held even with no probes scanning web content and no classifiers checking actions.

*Did every model use the same thinking setting on that evaluation?*
No. Sonnet 5, Opus 5 and Fable 5 ran with adaptive thinking, Anthropic's newer default, at medium effort. Claude Opus 4.5 does not support adaptive thinking and ran with extended thinking.

*Why were thinking-enabled results reported at all?*
The results discussed in November 2025 had been run without extended thinking. Thinking cannot be disabled for Fable 5, so Anthropic reported thinking-enabled results in August 2026.

*Was the grading the same as in November 2025?*
It changed, because the November grader model was no longer available. Anthropic replaced it with a more capable grading pipeline and added manual review of successful attacks. According to Anthropic, this combination produces fewer false positives.

*What does it mean for an attack to reach the model?*
It means the model sees the attack. In some cases the actions Claude takes result in it never encountering the malicious instructions. On the newer evaluation, built from attacks sourced by professional red-teamers, fewer attacks reached Opus 4.5 because of how that model behaved, but its percentage of successful attacks was still the highest.